**Code review: adding permission relay to a Claude Code channel**

*Context: a TypeScript channel server on Bun, built with `@modelcontextprotocol/sdk`. A channel is an MCP server that pushes events into a Claude Code session. Channels are in research preview, and Team and Enterprise organizations must explicitly enable them. Permission relay lets a trusted remote sender approve or deny tool use.*

**Comment 1: capability nesting.** The draft placed `tools` inside `experimental` and left out the relay key. Only the two `claude/channel` keys belong under `experimental`, with `tools` one level up:

```ts
capabilities: {
  experimental: {
    'claude/channel': {},             // registers the notification listener
    'claude/channel/permission': {},  // opts in to permission relay
  },
  tools: {},                          // lets Claude discover the reply tool
},
```

**Comment 2: routing by method.** Serving the SSE stream on `GET /events` is correct, since it lets `curl -N` watch outbound messages as they happen. `POST` carries everything inbound, so check the `X-Sender` header there before acting on the body.

**Comment 3: verdicts are not chat.** The draft forwarded every body to Claude. An allowed sender's `yes <id>` or `no <id>` has to go to Claude Code as a verdict notification and stop there, never reaching Claude. Only the remaining bodies become channel events. Suggested order, where `allowed` is the sender allowlist and `nextId` is a counter:

```ts
const PERMISSION_REPLY_RE = /^\s*(y|yes|n|no)\s+([a-km-z]{5})\s*$/i

const body = await req.text()
const sender = req.headers.get('X-Sender') ?? ''
if (!allowed.has(sender)) return new Response('forbidden', { status: 403 })

const m = PERMISSION_REPLY_RE.exec(body)
if (m) {
  await mcp.notification({
    method: 'notifications/claude/channel/permission',
    params: {
      request_id: m[2].toLowerCase(),
      behavior: m[1].toLowerCase().startsWith('y') ? 'allow' : 'deny',
    },
  })
  return new Response('verdict recorded')
}

const chat_id = String(nextId++)
await mcp.notification({
  method: 'notifications/claude/channel',
  params: { content: body, meta: { chat_id, path: url.pathname } },
})
return new Response('ok')
```